**Q: A single user turn in our app went through nine resumed requests overnight, even though we set limits on every call. What did we miss?**

A limit for the turn itself. With Resumable Messages (a Claude API beta that lets a paused turn continue in a later, resuming request), `max_tokens`, `server_timeout_minutes`, and a server tool's `max_uses` each limit only one request. None of them looks at the turn as a whole, so all nine requests can respect those settings while the bill keeps growing.

If your code resumes every pause, keep a running total. Add up `usage` from each request of the turn, compare the sum with a limit that you choose, and stop resuming when the sum reaches it.